**Q: I'd love to print Claude's answer live as it streams from Amazon Bedrock, but I also need the whole thing in one string afterwards. Can I do both in one pass?**

One Python loop covers both. Start with an empty string, iterate over the stream returned by `converse_stream`, and act on the `contentBlockDelta` events, which hold the generated text chunks. Print each chunk and append it to the string:

```python
response = client.converse_stream(messages=messages, modelId=model_id)

text = ""
for event in response["stream"]:
    if "contentBlockDelta" in event:
        chunk = event["contentBlockDelta"]["delta"]["text"]
        print(chunk, end="")
        text += chunk

print("\n\nTotal Message:\n" + text)
```

`print(chunk, end="")` displays the text as it arrives without adding newlines, and `text += chunk` builds the full message. When the loop ends, `text` holds the complete response.